The install line for calling Claude with Google credentials, on the service that Anthropic operates, lists two names in Ruby and two in PHP: the Anthropic SDK and a Google auth library.

```bash
gem install anthropic googleauth
composer require anthropic-ai/sdk google/auth
```

Ruby code then calls `Anthropic::GoogleCloudClient.new`. PHP code declares `use Anthropic\GoogleCloud\Client;` and calls `new Client()`. Each yields that language's beta client for Claude Models on Google Cloud (Anthropic managed).